**The structure of a TRES Finance rollup rule request**

In TRES Finance, a rollup rule collapses repetitive sub-transactions into a single entry per interval. The tres-rollup-rules skill, part of the TRES Finance plugin for Claude Code, describes a creation request in two layers: an outer request and an inner RollupRule object.

The outer layer requires `name`, `interval` and `rule`. It may also carry `startDate`, `endDate` and `ruleId`, the last of which is used to edit a pending rule. The skill additionally sets `createdBy` to `AI`.

Inside `rule`, five fields are mandatory. `internalAccountId` is an integer identifying the wallet, `assetId` is the asset key, and `platform` is an enum. Direction comes from `balanceFactor`, which is INFLOW or OUTFLOW, and `fees` takes INCLUDE, EXCLUDE or ONLY.

Every other RollupRule field is optional, has a safe default, and should be set only when needed. Four concern counterparties: `senderIdentifier`, `recipientIdentifier`, `originalSenderPrefix` and `originalRecipientPrefix`. The list `methodIds`, the bounds `maxAmount` and `minAmount`, and `subtxType` (a value of the FinancialAction enum) narrow the match further. Both `excludeFiat` and `excludeInternal` default to false. The remaining three are `bufferInDays`, `cutoffTime` (in the format "HH:MM") and `rollupInternalTransfersOnly`.

That last flag, false by default, has effects beyond itself. When it is true, the rule rolls up only internal transfers and the rollup is paired with its inflow. The system then sets two further fields as well: `mergeWithInflowTx` and `runInternalTransferClassificationOnRollups`.